A protocol writer who needs to place an interim analysis, a sub-group analysis or an exploratory analysis has a numbered heading for each in the NIH/FDA clinical trial protocol template: 9.4.6, 9.4.7 and 9.4.9. Secondary endpoints, safety analyses, baseline descriptive statistics and individual participant data tabulation take 9.4.3, 9.4.4, 9.4.5 and 9.4.8, after the general approach and primary efficacy endpoint analysis. All of these sit under 9.4 Statistical Analyses in the template bundled with the clinical-trial-protocol skill in Anthropic's `anthropics/healthcare` repository.